**On-call log, with commentary: `invalid_grant` at 09:10**

The app in this example uses Linked billing from the Claude Platform OAuth beta. A connection ties each customer's Claude organization to a user profile, and this customer approved `offline_access`, so the connection has a refresh token.

**09:10.** A token refresh returns `invalid_grant`. The engineer holds off on relinking. After this error, or after any failed refresh that made the app stop refreshing a customer, a suspension and a cause on the app's own side have to be ruled out first.

**09:40.** Neither explains the failure, so the customer needs linking again.

**09:45.** She looks at the connection's state, which decides the procedure. An **Unlinked** profile would need only a new approval. An active connection without a refresh token would also go straight to approval, unless an access token had leaked. This profile reads **Linked** and its connection has a refresh token, so an unlink must precede the approval, as it would even if that token had been lost.

**10:00.** Billing through the connection will be down between the unlink and a successful code exchange. She contacts a member with the Billing role at the customer (the Admin role also qualifies), and they settle on 14:00.

**14:00.** Only this app's connection should end. In the Claude Console, an admin opens the app's **Overview** tab and selects **Unlink** from the customer's row menu under **Linked customers**.

**14:03.** The customer approves with the existing user profile and the unchanged scope, `offline_access` included.

**14:04.** The code exchange succeeds. The new `connection_id` and OAuth tokens replace the earlier ones in storage, and the profile reads **Linked**.